**Q: I'm rolling out the Common Room plugin for our sales team. What has to be in place before everything works, including pushing contacts into sequences?**

First, the Common Room MCP server, `mcp.commonroom.io/mcp`, must be connected and authenticated. It is the primary data source for all functionality in the Common Room plugin for Claude.

Two further requirements apply to specific features. Sequence enrollment, call lists and CRM export are allowed actions that a workspace admin has to turn on, under Settings → OAuth clients → Allowed actions. Separately, the `roi-attribution` skill, which ties Salesforce outcomes to rep activity, needs Salesforce opportunities mapped into Common Room. The calendar connector and the conversation intelligence connector are both optional.